# Architecture decision record: a back-end route for Claude API calls from a web dashboard

**Status:** Accepted

**Context.** The dashboard runs in the browser and needs text generated by Claude through the Claude API at `api.anthropic.com`. Anthropic offers three data handling arrangements for that API: legacy zero data retention (Legacy ZDR), HIPAA readiness, and Enterprise Frontier Safeguards (EFS ZDR), the last of which is in beta. The organization that owns the dashboard already has Legacy ZDR. Outside these arrangements, standard retention is described in Anthropic's commercial and consumer data retention policies.

**Options considered.**

1. The page's scripts call the Claude API themselves.
2. The page calls a route on the team's server, and the server calls the Claude API.

**Decision.** Option 2. Option 1 cannot work here, because the Claude API rejects cross-origin (CORS) requests from organizations that have a ZDR arrangement, and a direct browser call is such a request. Sending requests from one's own back end is the supported path for a web application in this situation.

**Consequences.**

- The team builds and operates the server route, and the browser never contacts Anthropic directly.
- Before the dashboard adopts another API feature, a developer checks the feature eligibility table, which lists the features that each arrangement covers.
- The ZDR contact for the Claude API is the Anthropic sales team. If the dashboard later moves to Claude Platform on AWS or Claude Models on Google Cloud (Anthropic managed), the contact becomes the Anthropic account representative. A move to Claude in Microsoft Foundry would follow that platform's own Legacy ZDR guidance, which also says where ZDR is enabled.